**Q: I write a weekly newsletter and have no footage of my own. Could the Descript plugin for Claude make a video out of an issue for LinkedIn?**

The Descript plugin includes article-to-video for this kind of job. As its Claude marketplace listing describes it, article-to-video takes a blog post, article, or newsletter and turns it into a short video. The key points of the piece appear as on-screen text over music and stock b-roll, meaning supplementary background footage. The result is made for sound-off feeds like LinkedIn and Instagram, with the main points carried by text on screen. Since the visuals are stock b-roll, the starting material is your written piece.